**Reaching users who work on claude.ai or in Cowork**

Some plugin authors have users on claude.ai or in Cowork. These users can be served with the folder the author already has, though the subset of components that applies on those surfaces is different, so the author should check which parts, among skills, agents, hooks, and MCP servers, are supported there. The folder that installs in these places is the ordinary Claude Code plugin directory.